Shoppers using a used-car comparison agent on the Claude API say every search feels unhurried. The developer set a timeout and a ceiling on calls, but the median time barely moved.

That is expected. Those limits are stops, enforced outside the model, and when set above what healthy tasks need they rarely move p50 or p90. They bound the worst case. Two prompt changes aim at the typical task as well as the tail: telling the model that time matters, and showing it the elapsed time against any limit, appended after the newest user message without rewriting earlier content.

Anthropic's cost optimization guidance gives a recipe, a placement and a measured effect. Those figures hold only for the placement that was measured, so a different placement needs its own timing. An eval run is also needed, because pressure to finish can cost quality.